**Questions and Answers: When a Lower-Cost Claude Model Fits**

These answers reflect Anthropic's guidance on Claude model selection, published in an article dated July 24, 2026.

*Which Claude class is the cheapest and fastest?*
Haiku is Anthropic's lowest-cost and fastest model class. Its models are designed for high-frequency workloads where both latency and cost matter.

*Does high volume justify moving to a lower class?*
It may. Unit economics is one of four questions Anthropic recommends asking, and it says higher production volumes may be more appropriate for lower classes of models, particularly if evaluations show those tasks being completed satisfactorily.

*What are the other three questions?*
The first concerns how hard the task is: work that typically takes a lot of time, has multiple steps or is previously unsolved calls for a more capable class. The second concerns latency needs. The third concerns access constraints, since not all organizations make every model class available to every role.

*Can a lower-cost model get help from a stronger one?*
Yes, through the advisor strategy. A faster, lower-cost worker model, also called the executor, calls on a more intelligent model to check its plan and evaluate its work. The coaching happens only when it is needed, and Anthropic says the method improves performance by a substantial amount.

*What result did Anthropic report for that strategy?*
Its example came from SWE-bench Pro. Sonnet 5, advised by Fable 5, was within 10% of Fable 5's score, and the pairing cost 63% of the price of using Fable 5 for the whole task.